**Grading a file that was edited, not created**

Some eval cases for a Claude Code plugin expect Claude to change a file that is already there, such as one the scaffold set up. To verify that work in `claude plugin eval`, either grade the file's contents or confirm the edit with a `tool_used` grader, which counts calls to a tool, set to `Edit`. An existence check doesn't serve here, because it considers only files newly created during the run and overlooks both scaffold-created and edited-only files. The grader type with that limit is `file_exists`.